**Q: A colleague pasted a Slack workspace ID and channel ID into a ticket and asked what Claude Tag settings that channel has. Is there a single request for that?**

Plan on two requests in the Claude Tag API (beta, Claude Enterprise organizations only). Get Slack Channel takes the API's own `slch_` ID, so find that first.

1. Call List Slack Channels with `slack_workspace_id` and `slack_channel_id` set to the values from Slack. If the channel is set up under those IDs, one item comes back.
2. Pass that item's `slch_` ID to Get Slack Channel.

Workspaces work the same way: filter List Slack Workspaces by `slack_workspace_id`, then send the resulting `slws_` ID to Get Slack Workspace. An empty list in step 1 means that nothing is set up under those IDs.